**Seeking Anthropic records as evidence in an official investigation**

An officer who needs records from Anthropic for a case should first check one thing: whether they are a law enforcement agent with authorization to gather evidence in connection with an official investigation. An agent who meets that condition may ask for the records, and email is the channel for doing so. Anthropic handles such messages as law enforcement requests, and it asks that they include details about the agency, the contact person and the legal inquiry.